A contract developer has been hired by a furniture retailer to add shared sessions between shoppers and sales staff. He has wired up the shopper-facing page and wonders what else must be in place before anyone can begin a session. Does the staff console need the same work, and what about tokens?

According to the cobrowse-sdk skill in the Zoom plugin, a Claude plugin for planning, building and debugging Zoom integrations, the typical Zoom Cobrowse SDK flow opens with two setup steps. First, the SDK is initialized on both the customer page and the agent page, so his staff console needs initialization too. Second, JWT tokens are generated, and they are role-specific, the roles in this flow being customer and agent. These two steps come ahead of the point where the customer starts a session, so he schedules the agent page next and token generation after it.